Halfway through setting up her study assistant, Mei-Ling, who is preparing for the bar, sees a short list of storage services with different symbols beside them and needs to know which ones require action.

The law-student plugin in Anthropic's claude-for-legal repository reports integrations in a fixed form, given in its cold-start-interview skill:

```
- ✓ [Integration] — connected (tested)
- ⚪ [Integration] — configured but not verified. Open your MCP settings to confirm.
- ✗ [Integration] — not found. [Feature] will fall back to [manual alternative]. [How to connect.]
```

A ✓ means a test call to the connector succeeded. A ⚪ appears when the connector is configured but there was no way to probe it, so Mei-Ling should confirm it in her MCP settings. A ✗ means it wasn't found, and the line names the manual fallback and explains how to connect it.